Marcus maintains an agent that files expense reports. Sometimes it sits still after he approves one action, and he cannot tell what else it is waiting for.

In the Claude API's Managed Agents beta, an agent blocked on user-input events, such as a tool confirmation or a custom tool result, emits `session.status_idle` with `stop_reason.type` set to `requires_action`. The `event_ids` array names the events it is blocked on:

```json
{
  "type": "session.status_idle",
  "stop_reason": {
    "type": "requires_action",
    "event_ids": ["<first id>", "<second id>"]
  }
}
```

(Other fields are omitted.) Resolving every listed event moves the session back to running. Resolving only some of them makes the session emit `session.status_idle` again with the remaining ids, which explains the stall Marcus saw. Sessions with `async_tools` enabled can resume earlier, and several idle events can repeat an id, so each call should run only once.